A status report needs a time span and a subject. In Anthropic's Operations plugin, both are supplied as arguments: the period comes first as weekly, monthly or quarterly, and the project or team being reported on comes second. The pattern is written `[weekly | monthly | quarterly] [project or team]`, and the command that takes it is `/status-report`.